**A plugin connector that offers no way to sign in**

Siobhan, a project coordinator at a construction company, opens a plugin's site-reports connector in Claude Desktop on 3P (third-party) and reads: "This connector is provided by a plugin, and you can't sign in to it here." A colleague on a version before Claude Desktop 19.28495.1 sees the same message with "cannot" in place of "can't".

The message describes how the plugin declares its remote MCP server. The server's entry in the plugin's `.mcp.json` file uses a `${…}` placeholder or the `headersHelper` field.

What matters next is whether Claude can use the server. If it can't, Siobhan's administrator should replace it with a managed MCP server: an entry in `managedMcpServers` with a `transport`, the plugin server's `url`, and either `oauth` or `headersHelper`. Claude Desktop then uses that entry in place of the plugin's server.